**Which of these plugin names are valid?**

*`pr-review-2`, `PR-review`, `pr review`, `pr.review`, `café-menu`. Which pass?*

The first and the last. In `.claude-plugin/plugin.json`, the plugin's manifest, the Claude Enterprise Plugins API limits `name` to lowercase letters, digits, and hyphens, with a ceiling of 64 characters. The letters may come from any alphabet, which is why `café-menu` is acceptable.

The other three each break a rule:

* `PR-review` contains uppercase letters.
* `pr review` contains a space.
* `pr.review` contains punctuation other than a hyphen.

An underscore, as in `pr_review`, is rejected as well. An upload with an invalid `name` returns `400`, and the server stores no plugin or version.